**Q: My Claude Code background session fails right as it starts, and I have no idea where to look for the reason. Any pointers?**

On macOS and Linux, open `daemon.log`. Claude Code 2.1.333 (November 30, 2026) improved how background session start-up failures are reported, and `daemon.log` began showing the start of the error on those two platforms. Expect the beginning of the error there rather than necessarily all of it.

Mac users got a second aid in that release. When the failure is a macOS folder refusal, Claude Code points to Privacy & Security, so that is where to look next if you see that pointer. Both improvements arrived in 2.1.333, and `claude --version` tells you whether you have it.